The Skill directory is the unit of packaging for Agent Skills on Claude Platform, and it may hold more than `SKILL.md`. A custom Skill named `pdf-processing` illustrates the layout:

```
pdf-processing/
  SKILL.md
  FORMS.md
  REFERENCE.md
  scripts/
    fill_form.py
```

Here `SKILL.md` carries the main instructions, `FORMS.md` is a form-filling guide, `REFERENCE.md` is a detailed API reference, and `scripts/fill_form.py` is a utility script. The files beside `SKILL.md` are Level 3 content. They load as needed, and Claude accesses them only when they are referenced.